**Troubleshooting: When You Cannot Tell Whether AI Helped Your Creative Work**

These entries apply ideas from the Description and Discernment lesson of the Claude Academy course "AI Fluency for Creative Work". In that lesson, a creator describes their practice and then derives explicit standards from the description.

**Symptom: the AI's output does not fit how you work, and you cannot say what is wrong with it.**
Check two things. If you never described your practice, the AI could not serve it. If your standards were never made explicit, you have no way to evaluate the output against them. Write the description first, then the standards.

**Symptom: you used AI at several points in a project and do not know which uses were good.**
Your Process standards, the ones for how you make things, are probably too broad. They belong at the level of the single step. With a standard for each step, you can ask whether AI at that step served the work or undermined it.

**Symptom: every piece passes your standards.**
The standards may not separate adequate work from excellent work. The lesson's exercise, the Practice Articulation Workbook, ends with a calibration for this purpose: apply the standards to one of your older pieces and confirm that they can tell the two apart.

**Symptom: you have standards for your pieces and your steps, but none for your own conduct.**
The Performance layer is missing. In this lesson, Performance refers to your behavior as a working creator. Of the three layers, Product, Process, and Performance, it is the one that AI affects most over time.